**Two things called "self-hosted" in Claude Managed Agents**

*Is a self-hosted sandbox the same as self-hosted Claude Managed Agents?*

No. A self-hosted sandbox is one of two environment options, the other being the default Anthropic-managed cloud environment. An environment only sets where tools and code run, inside a sandbox such as a container. With self-hosted Claude Managed Agents, you run the entire Managed Agents service, and agents, sessions and session history are stored on your infrastructure.

*Does running the whole service keep conversations away from Anthropic?*

Not by default. Each model request still sends Anthropic the conversation history and the tool results.

*How do I get self-hosted Claude Managed Agents?*

Contact your Anthropic account team to request access.

*Does a self-hosted sandbox shorten retention or widen compliance coverage?*

It does neither. In both environment types, conversation history and tool results go to the Anthropic-operated service so that the model can receive each result, and compliance coverage and the retention of conversation history are identical.

*Is Managed Agents eligible for ZDR?*

Generally it isn't. The exception is self-hosted Managed Agents under Legacy ZDR. Sessions hold state, and a transcript remains until you delete it.

*What is the release status?*

Managed Agents is in beta under the header `managed-agents-2026-04-01`. Its four platforms, all at beta status, are the Claude API, Amazon Bedrock, Claude Platform on AWS, and Claude Models on Google Cloud (Anthropic managed).